# Design note: inventorying the Claude Science desktop app on Macs

**Scope.** This note lists what an endpoint inventory should look for on macOS for the now-closed Claude Science desktop app.

**Search two Applications folders.** The app is named **Claude Science**. It can be in the **Applications** folder or in the **Applications** folder inside the member's home folder.

**Expect two launch paths.** The running program's location depends on how Claude Science opens. In a browser tab, it runs from a copy at `~/.claude-science/bin/claude-science`. In its own window, it runs from inside the app.

**Include Application Support for windowed Macs.** Opening in its own window adds another location, `~/Library/Application Support/Claude Science`. It holds window settings, logs and the window's page storage. That page storage includes unsent message drafts.

**Record the data directory.** Member content is stored locally in the data directory, which is `~/.claude-science/` unless another is set. Under orgs/`<organization-id>`/, a subfolder for each organization, the app keeps conversations, generated artifacts, delegation configurations and workspace files as a local database plus files.

**Why the inventory falls to endpoint tooling.** These folders are ordinary local application data, governed by the organization's own tools. No copy of them is hosted by Anthropic, which puts them out of reach of both Custom Data Retention and Org Data Export. That statement concerns the folders only. Anthropic does receive certain data from the app, among it the session transcripts available to Enterprise organizations that have the Compliance API enabled.